**AgentPhone: a phone line for AI agents**

AgentPhone is a connector listed in the Claude marketplace under the tagline "Phone numbers for AI Agents." Its purpose is to give an AI agent a phone line of its own. A connector of this kind supplies tools, and a tool call is a request to run one of them. With AgentPhone, every telephone action takes that form.

The sequence begins with a number. An agent, or a person working in Claude, can buy a dedicated US or Canada number on the fly. From then on the agent can send messages, receive them, reply to them and place voice calls, and it does all of this through tool calls with full conversation context.

AgentPhone's listing explains the design by contrast. It describes traditional telephony APIs as built for one-way alerts and OTP codes, the one-time passcodes sent to a phone. AgentPhone, it says, is built for two-way conversation. An agent can read an incoming text thread or handle a live call, understand it and respond in context, "just like a person would."

The listing draws a further conclusion from that design. It claims that two-way conversation makes voice and messaging "a first-class communication and identity channel for agents." Three uses are named in support: reaching customers, coordinating with people and running calls end to end.